`/v1/organizations/webhooks`, the Admin API path for organization webhooks (beta, Claude API), answers `404` in two cases that concern the organization and not the request. The first is that Anthropic hasn't turned the feature on for that organization. The second is that the organization has HIPAA readiness enabled, which rules out organization webhooks altogether. In either case, a well-formed request with the right header and an accepted credential still gets the `404`.